If the replacement install in a Claude Enterprise MCP tunnel certificate option change uses a certificate authority (CA) already on the tunnel, the old install stays until later. It also stays when no other install uses the tunnel's second CA, or when an install other than an added host shares the old install's CA. When none of those cases applies, take off the old install's added hosts, then the old install, and set up the replacement afterward. That path is early removal.